Students on a classroom robotics platform each get a project folder, and an assistant built on Claude edits their code there. A tester types a request that mentions `../`, and the prototype happily opens a file outside the folder.

The prototype uses the text editor tool on the Claude API, which runs in the developer's environment and has access to the local filesystem. Proper security measures are therefore part of implementing it:

* **Validate file paths** to prevent directory traversal, meaning a path that climbs out of the intended folder.
* **Create backups** before making changes.
* **Handle errors gracefully.** A failure can return as a `tool_result` with `"is_error": true` and content such as `"Error: File not found"`.
* **Implement permissions checks.**

On this platform, the handler examines `path` on every `view`, `str_replace`, `create` and `insert` call, and refuses anything outside the student's folder before opening it.